**Our organization runs on customer-managed encryption keys. Which Bundle changes will the Claude Tag API turn down?**

An organization that uses customer-managed encryption keys (CMEK) can't add repositories or plugins through this API, and it can't add or update credentials or domain entries. The code `cmek_operation_unsupported`, with status `400`, reports that refusal. Its message is one of these, with braces marking the varying part:

```text
{field}: entries cannot be added through this API for an organization that uses customer-managed encryption keys
```

```text
this API stores no {credential or domain} for an organization that uses customer-managed encryption keys
```

Ask your Anthropic account team what your organization can change. The Claude Tag API is in beta for Claude Enterprise organizations only.